A cosmetics holding company has a parent organization and several brand organizations in Claude Enterprise. An analyst's tool reads each brand's plugin list by naming the brand in the request, and she budgets 300 reads a minute for every brand. The tool is throttled long before it reaches that total.

In the Plugins API, the key decides where a read that passes `organization_id` is counted:

- It counts against the limit of the organization in which the key was created.
- If the key has no organization of its own, it counts against the parent organization's limit.

The organization named in `organization_id` does not change this. All of her reads use one key, so they all draw on a single allowance of 300 requests per minute. She should pace the whole tool to that figure, leaving room for that organization's other keys, which share it.